An unexplained CA on a Claude Enterprise MCP tunnel is a listed certificate authority that nobody can account for. Handle it with an Owner by following the procedure to revoke an unused certificate, which begins by ruling out an old CA that an install still serves. If that check doesn't explain the CA, also follow the response for a compromised MCP tunnel. This applies even when the Owner has already revoked the CA.